On a whiteboard at a recipe publisher, Tomás has drawn four boxes joined by arrows: read the submitted recipe, list its ingredients, rewrite the instructions in house style, and draft a short introduction. Every submission passes through the same boxes in the same order, and he wants to know how to build this with the Claude API.

His drawing describes a workflow, which is a predefined series of calls to Claude designed to solve a known problem or set of problems. The approach is meant for cases where the developer can picture the flow of steps ahead of time and knows the exact sequence needed to finish the task.

Tomás passes that test, since the sequence is already on the board. He turns each box into its own call to Claude, and his application runs the calls in the order he drew.